# How to review a spend limit increase request with the Claude Platform Organization API

A spend limit increase request that is still pending can be approved or denied through the Claude Platform Organization API. These steps find a request, gather context and record the decision.

**1. List the requests.** The list comes back with the most recent request first.

```
GET /v1/organizations/spend_limit_increase_requests
```

**2. Open a single request** by placing its ID in the path.

```
GET /v1/organizations/spend_limit_increase_requests/{spend_limit_increase_request_id}
```

**3. Check current limits and spending.** List Effective Spend Limits returns, for each member, the effective spend limit and the spend for the period to date.

```
GET /v1/organizations/spend_limits/effective
```

**4. Look at activity if more context is useful.** The first call below returns per-user activity for a given day, with cursor-based pagination. The second returns organization-wide activity summaries for a date range.

```
GET /v1/organizations/analytics/users
GET /v1/organizations/analytics/summaries
```

**5. Decide.** Approval and denial are separate `POST` calls, each formed by adding a final segment to the request's own path. Both apply to pending requests.

```
POST /v1/organizations/spend_limit_increase_requests/{spend_limit_increase_request_id}/approve
POST /v1/organizations/spend_limit_increase_requests/{spend_limit_increase_request_id}/deny
```

Rate limits have an endpoint of their own, apart from the spend limit endpoints. To see the Messages API rate limits for the organization, call List Organization Rate Limits at `GET /v1/organizations/rate_limits`.